# Questions and Answers: Skills or Project Instructions in Claude?

**What is a skill?**
A skill adds a specific behavior or capability to your conversations with Claude. It may change how Claude communicates, bring specialized expertise to bear, or define a repeatable behavior that you activate on demand.

**I want Claude's replies to sound more like my own writing. Which feature does that?**
Skills do. Applying communication patterns based on your writing or preferences is one of their uses, along with adjusting the tone and format of Claude's responses.

**Are skills only about style?**
No. They can also give Claude specialized capabilities for particular tasks or topics.

**I am spending several weeks on one grant proposal across many chats. Is a skill the best tool?**
Project instructions fit that need. They give Claude the context and requirements of one project, and they are especially helpful for focused tasks or when Claude has to keep consistent context over multiple conversations within the same project.

**How do I tell the two apart quickly?**
Ask what you are supplying. Guidance or context that belongs to a particular project goes in project instructions. A customization of how Claude formats and delivers its responses calls for a skill.

**What if the preference should hold everywhere?**
Settings meant to affect all of your interactions with Claude go in profile instructions, the account-wide setting named Instructions for Claude.